An edit or a file command like `touch` in the working directories can be refused with no approval prompt in Claude Desktop 18.57950.2 and later on an LLM gateway. Claude Code does this in Auto mode when the model provider declined to judge a call or considered the conversation too long. It is an exception to the silent no-verdict case. Ordinarily, rewritten `tool_use` IDs or a provider reply that the review couldn't run this time produce no message at all, and work goes on under Claude Code's built-in safety check for as long as that check exists.